A trip planner on Claude Sonnet 5.6 lets travelers switch from "budget" to "luxury" mode, which swaps its instructions. The developer wants that switch to go through without an error, even after many turns in which the model reasoned before answering.

The planner uses message threads, the beta Claude Messages API feature (header `message-threads-2026-08-12`) that holds a conversation on the server. A new `system` or `tools` value requires a new thread, created with the full conversation. On Claude Sonnet 5.6, as on several other models, that change invalidates the stored `thinking` and `redacted_thinking` blocks, and the create request can fail with a 400.

The fix is a filter before sending: leave every `thinking` and `redacted_thinking` block out of the conversation in the create request. The cost is that Claude Sonnet 5.6 then answers without that earlier reasoning.